**Knowing which VS Code conversation needs you**

With several Claude Code conversations open in VS Code tabs, one may be stopped at a permission request while another has completed its work out of view. The extension signals both cases on the tab's icon. A pending permission request shows as a blue dot. Work that Claude finished while the tab was hidden shows as an orange dot. Checking the dot's color tells you which tab to return to and why.